If a call to Claude Fable 5.2 fails, a meeting-notes service retries it on Claude Fable 5. The retries succeed, but the developer suspects that part of the history goes missing and has no log that proves it.

The suspicion is right. When a router switch, a client-side retry or a classifier refusal fallback moves a conversation from Claude Fable 5.2 to another model, the API drops the `thinking` blocks (the stored reasoning) that the other model can't read. Claude Fable 5 is one such model. The request succeeds, and the dropped input tokens aren't billed. To see what was removed, send the `thinking-binding-controls-2026-08-01` beta header. With it, `input_transformations` lists each dropped block with `reason: "model_binding_mismatch"`, which the service can record to learn which retried conversations went on without earlier reasoning.